**Bash sandbox and credentials in `claude -p`**

Claude Code's Bash sandbox, in v2.1.341 or later, hides common credential locations by default. With the sandbox on, a command that depends on credentials, such as `aws` or an SSH-signed `git commit`, can therefore fail during a non-interactive `claude -p` run. Retrying the command outside the sandbox may need approval, and when nobody is present to approve it, that retry is denied. The fix is to give the command access to the credentials on the machine that runs the script.